`CLAUDE_CODE_USE_VERTEX` can stay set when Claude Code is configured for Claude Models on Google Cloud (Anthropic managed), the Claude API that Anthropic runs through your Google Cloud project. Three other variables are treated differently. If Claude Code asks you to log in, or the `API provider` line in `/status` doesn't contain `on Google Cloud`, remove `CLAUDE_CODE_USE_BEDROCK`, `CLAUDE_CODE_USE_FOUNDRY`, and `CLAUDE_CODE_USE_ANTHROPIC_AWS` from your shell and your settings files.